**Plugin sync to Claude Code**

Plugin sync brings Claude plugins from a Claude account into Claude Code. It covers plugins the user installed and plugins the user's organization distributed to them. Sync needs Claude Code v2.1.273 or later, signed in with a Claude account, and it happens once each time Claude Code starts. Someone who signed in on an older version sees sync begin within a few hours, or right away after running `/login` again. Plugins do not sync when Claude Code is signed in with an API key or runs on a cloud provider such as Amazon Bedrock.